What should a user see when no model on the fallback list will answer? The application supplies that message itself. Another Claude model can usually answer a declined request, but usually is not always: `claude-haiku-5-5` and then `claude-sonnet-5-5` might each decline. In that case a hand-written Claude API retry loop runs out of models, the last refusal stands, and the final response reports `stop_reason: "refusal"`.